`metadata` and `name` are examples of user profile fields on Claude Platform. Customer-managed encryption keys (CMEK) don't apply to profile fields, which are encrypted with Anthropic's key. User profiles stay available to organizations that use CMEK, with one warning from Anthropic: don't store sensitive personal data in profile `metadata`.